**Q:** Which requests does the privacy-legal dsar-response skill treat as too sensitive for routine handling?

**A:** Anthropic's dsar-response skill, in the claude-for-legal repository, tells Claude to escalate a Data Subject Access Request (DSAR) according to the escalation table in the plugin's configuration file, `~/.claude/plugins/config/claude-for-legal/privacy-legal/CLAUDE.md`. It lists five triggers:

- The requester is, or might be, a plaintiff, opposing counsel or journalist.
- The scope is unusual, such as "all data including internal communications about me".
- A litigation hold covers the individual's data.
- The requester is disputing a previous DSAR response.
- Any regulator is cc'd or mentioned.